A small newsroom's Flask app accepts agent notifications at `/webhook` and trusts whatever JSON is posted there. Anyone who guesses the URL could fake a message.

Claude Managed Agents webhooks (beta) are signed, and the Python SDK verifies them. Install the extra with `pip install "anthropic[webhooks]"` and set `ANTHROPIC_WEBHOOK_SIGNING_KEY` to the endpoint's `whsec_` secret. Then pass the request body as text, plus the headers, to `unwrap()`:

```python
from flask import Flask, request
import anthropic
import standardwebhooks

client = anthropic.Anthropic()
app = Flask(__name__)


@app.route("/webhook", methods=["POST"])
def webhook():
    try:
        event = client.beta.webhooks.unwrap(
            request.get_data(as_text=True),
            headers=dict(request.headers),
        )
    except standardwebhooks.WebhookVerificationError:
        return "invalid signature", 400
    return "", 200
```

A bad signature or a stale payload (older than 5 minutes) raises `standardwebhooks.WebhookVerificationError`, and the route answers with a 400. On success, `event` holds the parsed event, ready for the newsroom's own handling.